```text
fallbacks: Extra inputs are not permitted
```

Two causes produce this 400 `invalid_request_error` when a request tries server-side fallback, the Claude API beta that retries refusals on another model. Either the request carries no accepted `server-side-fallback` beta, in which case send `server-side-fallback-2026-07-01`, or the platform doesn't take the `fallbacks` field, in which case use client-side fallback.